Deploying a production-ready agent from scratch, then debugging and monitoring it live in the developer console, is the work set out for attendees of one Code with Claude session. The product used for the build is Claude Managed Agents, and the format is described as hands-on, with participants doing the deployment themselves. That session is titled "Build a production-ready agent with Claude Managed Agents".